A release engineer reviewing a suggested security fix wants to spot changes that a line count would hide, such as a moved file, altered permissions or an edited binary file. The Claude Security plugin for Claude Code covers these cases in the diffstat, the per-file overview of changes in each `F<n>.md` patch note, where `F<n>` is the finding id.

Three conventions apply there. A rename is shown as `old => new`. A file's permission change is named beside its path. A binary file is sized as `(binary)`. The script `patch_artifacts.py` renders the note into `<report dir>/patches/`, so the engineer can scan the diffstat for these markers before opening the matching `F<n>.patch` file.